Omitting a setting from the Terraform configuration of a Claude Tag Slack channel usually clears it. That is what happens to `enabled`, `instructions`, `model`, `environment_id` and `guest_policy`, which are then inherited. One setting is an exception and stays as it is when `settings` does not mention it. On `anthropic_beta_claude_tag_slack_channel` in the Anthropic Terraform provider, that exception is `reply_mode`.